Context persistence, according to Anthropic's Zero Trust for AI agents guide, is the trait that allows agents to maintain memory across sessions. What gets remembered includes previous interactions, learned preferences and knowledge. The guide credits this memory with making AI assistants more capable, and it adds that the same memory creates new data protection needs.